**I've already written some HCL that handles `sources.guest_policy` from `anthropic_beta_claude_tag_slack_channels`, and now I want to do the same for instructions. I'm assuming the entries there use the same set of level names. Is that right?**

Yes. In this data source of the Anthropic Terraform provider (public beta), every entry of `items.sources.instructions` carries the same six read-only members as `items.sources.guest_policy`. They are `default`, `slack_channel`, `slack_default`, `slack_grid_channel`, `slack_parent_channel` and `slack_workspace`. The difference is the outer shape. `sources.guest_policy` is a single object, while `sources.instructions` is a list, because several settings levels can contribute text to a channel's `instructions`. The list runs broadest first, in the order the text is joined, and it is empty when no level contributes.